Deciding whether to resolve a support ticket or escalate it is a judgment call, and Anthropic's agent-sdk-workshop repository has an exercise built around teaching an agent to make that call well. The agent works at tier 1, the first line of support, where it triages incoming tickets and searches a knowledge base before choosing between resolution and escalation. This exercise is the customer-support breakout, titled "Customer Support Agent".